Halfway through a long data-migration conversation, the agent adopted a bad table layout, and everything afterward was built on it. Luis, a data engineer, has been starting over and retyping his early instructions by hand.

The Python Agent SDK lets him return to the last good point. The `resume_session_at` option of `ClaudeAgentOptions` takes a message UUID. When resuming, it loads the conversation only up to and including the message with that UUID. It is used with `resume`, which holds the session ID, and usually with `fork_session`, which forks to a new session ID instead of continuing the original session.

```python
options = ClaudeAgentOptions(
    resume=session_id,
    resume_session_at=last_good_message_uuid,
    fork_session=True,
)
```

Both variables are strings that Luis supplies. The option defaults to `None` and requires Python Agent SDK 0.2.137 or later.